Teachers using a school fundraising tracker first ask Claude to total donations in a workbook, then ask for slides to show the parents' committee. The developer uses prompt caching and sees the slide request miss the cache.

The cause is the Agent Skills list in the Messages API `container`. The two requests share `tools=[{"type": "code_execution_20250825", "name": "code_execution"}]` but differ in this Python value:

```python
# First request
container = {
    "skills": [{"type": "anthropic", "skill_id": "xlsx", "version": "latest"}]
}

# Second request
container = {
    "skills": [
        {"type": "anthropic", "skill_id": "xlsx", "version": "latest"},
        {"type": "anthropic", "skill_id": "pptx", "version": "latest"},
    ]
}
```

Skills render into the system prompt, so going from `xlsx` alone to `xlsx` plus `pptx` alters the prefix, and the second call is a cache miss. An identical list on both calls is a cache hit. The tradeoff is that carrying an unused Skill affects performance.